Marta runs IT for a small logistics firm and keeps a spreadsheet of the company's Slack workspaces, listed by the IDs Slack assigns. She manages the firm's Anthropic organization with Terraform and wants to match each connected workspace to its spreadsheet row.

The Anthropic Terraform provider, which is in public beta, gives her that value through the `anthropic_beta_claude_tag_slack_workspace` data source, which reads a Slack workspace the organization has connected. Its read-only `slack` block holds `workspace_id`, a String that is Slack's own identifier for the workspace. That value starts with `T`, such as `T0123ABCD`, and differs from the data source's `id`, which starts with `slws_`.

```hcl
data "anthropic_beta_claude_tag_slack_workspace" "main" {
  id = var.workspace_id
}

output "slack_workspace_id" {
  value = data.anthropic_beta_claude_tag_slack_workspace.main.slack.workspace_id
}
```

Here `var.workspace_id` holds the `slws_` identifier, and the output gives the `T` value for her spreadsheet.